# Briefing: "Build with Claude" at the Code w/ Claude 2026 Makers Station

**What it was.** "Build with Claude" was a hands-on hardware activity at the Makers Station of Code w/ Claude 2026. Participants had three things to work with: an M5Stack Cardputer, a USB-C cable and Claude Code.

**Who did what.** The person decided on the idea and told Claude what to build. Claude handled the programming and then flashed the result, which means loading the code onto the Cardputer. The Makers Station page summed up Claude's part in one line: "Claude will write the code and flash it over."

**Suggested ideas.** The page offered three examples of things to ask for:

- a magic 8-ball that gives an answer when the device is shaken
- a pocket weather report
- a pixel pet that wiggles while Claude is thinking

It also invited people to return for another round: "Try it out, then come back and make something else."

**Supplied materials.** A GitHub repo provides the project files. Downloading them brings in a complete suite of pre-made projects, their dependencies and a Claude Code skill. The repo's README is where the detailed, step-by-step instructions are kept.